# Decision guide: where matter information lives in the ip-legal plugin

The matter-workspace skill in the ip-legal plugin (Anthropic's claude-for-legal repository) keeps each matter, meaning one client engagement, in a folder named by its slug, such as `novacorp-fto`. The question being asked determines where to look or write.

**Is it a description of the matter?** Use `matter.md`. Under a work-product header that differs by role (set by the plugin config's `## Outputs` and by `## Who's using this` in the practice-level CLAUDE.md), it lists Slug, Opened date, Status and a Confidentiality level of standard, heightened or clean-team. Six headings follow: Parties, Matter type, Key facts, Matter-specific overrides, Related matters, and Notes on confidentiality.

**Is it the kind of work?** That belongs under Matter type, with a one-line rationale. Nine values are available: trademark clearance, trademark enforcement, DMCA, patent FTO, patent infringement, IP clause review, OSS compliance, portfolio maintenance and other.

**Is it the story in brief?** Key facts holds 2–5 sentences on the subject of the matter, its stakeholders, the stakes, and how it differs from the default posture.

**Is it something that happened on a date?** Use `history.md`, an event log that is only appended to and shows the latest entry first. It begins with a dated "Matter opened" entry recording the completed intake, the slug and the active status, plus any early context beyond matter.md. The template's example is "Opened in response to watch-service hit on `APEXLEAF` in class 25."

**Is it an overview of all matters?** Run `/ip-legal:matter-workspace list`. It goes through `matters/*/matter.md`, takes the status from each file's front-matter or opening lines, and prints Slug, Client, Matter type, Status, Opened and Active columns. An asterisk (`*`) flags the active matter, and anything in `_archived/*` gets its own "Archived" heading.